**Division of labor: poller, item handler and your loop**

Three parties share the job when a webhook wakes a self-hosted worker for Claude Managed Agents. The work poller claims items from the environment's queue, the item handler (`handle_item`, `handleItem` or `HandleItem`) services one claimed item, and a short loop of application code joins them. Knowing which party owns each duty keeps the loop small.

| Duty | Owner | Consequence for the code |
|---|---|---|
| Claiming items | Poller | Iterate it until the drain ends |
| Stopping a serviced item | Item handler | Turn the poller's auto-stop off |
| Skipping non-session items | Item handler | Omit any `work.data.type` test |
| Forwarding the work secret | Your loop | Pass `work.secret` every time |

In the TypeScript SDK the arrangement runs as a detached promise, started by the HTTP handler and not awaited there:

```typescript
const items = client.beta.environments.work.poller({
  environmentId, environmentKey, blockMs: null,
  reclaimOlderThanMs: 2000, drain: true, autoStop: false,
});
for await (const work of items) {
  await client.beta.environments.work.worker({ workdir }).handleItem({
    workId: work.id, environmentId, sessionId: work.data.id,
    environmentKey, workSecret: work.secret,
  });
}
```

Stopping belongs to the handler, which force-stops the item itself. The poller option is therefore disabled in each language: `autoStop: false` in TypeScript, `auto_stop=False` in Python and `AutoStop: param.NewOpt(false)` in Go.

Filtering also belongs to the handler. The queue can hold items that are not sessions, and the handler skips those without help, so each claimed item can be passed straight through.

The secret is the loop's responsibility. It travels as `workSecret` in TypeScript, `work_secret` in Python and `WorkSecret` in Go, and it allows the worker to mount the session's memory stores. When the loop drops it, a session that has memory stores fails at claim time.